An advisor request with no matching result means that the call has not run yet. With the Claude API's beta advisor tool, the response then holds this block and no `advisor_tool_result` for it:

```json
{"type": "server_tool_use", "id": "srvtoolu_abc123", "name": "advisor", "input": {}}
```

If the turn was paused, put that assistant message into `messages` untouched, block included, and send again with the same advisor tool and `advisor-tool-2026-03-01` header, adding no user message or `tool_result`. The pending call runs and the executor model's turn continues. Repeat on another pause. With Resumable Messages (beta) enabled, use the resumption token. Such a response is marked `stop_reason: "pause_turn"`.